A subscription coffee company shows a spinner while its analytics helper crunches order records. The developer needs to recognize when the script has finished and find what it printed.

For programmatic tool calling on the Claude API, where Claude's code calls your tools inside a code execution container (version `code_execution_20260120` or later), completion has its own block. After every tool call has been answered and the code ends, the response carries a `code_execution_tool_result`:

```json
{
  "type": "code_execution_tool_result",
  "tool_use_id": "srvtoolu_xyz789",
  "content": {
    "type": "code_execution_result",
    "stdout": "Analysis complete. Top 5 customers identified from 847 total records.",
    "stderr": "",
    "return_code": 0,
    "content": []
  }
}
```

Its `tool_use_id` is the `srvtoolu_` ID of the code execution. The nested `code_execution_result` object has four fields besides `type`: `stdout`, `stderr`, `return_code` and `content`. Printed output appears in `stdout`.